"Onboard New Customer" is the sample workflow that Anthropic's "The Complete Guide to Building Skills for Claude" uses to illustrate sequential workflow orchestration. It is written as numbered markdown steps, each naming an example MCP tool for Claude to call. Step 2 waits for payment method verification, and Step 3 uses the customer ID from Step 1.

```markdown
## Workflow: Onboard New Customer

### Step 1: Create Account
Call MCP tool: `create_customer`
Parameters: name, email, company

### Step 2: Setup Payment
Call MCP tool: `setup_payment_method`
Wait for: payment method verification

### Step 3: Create Subscription
Call MCP tool: `create_subscription`
Parameters: plan_id, customer_id (from Step 1)

### Step 4: Send Welcome Email
Call MCP tool: `send_email`
Template: welcome_email_template
```